**I just turned on OpenTelemetry for my Agent SDK app. Logs arrive quickly, but metrics seem to take ages. Is something broken?**

That gap matches the defaults. The Claude Agent SDK passes your telemetry settings to the Claude Code CLI, and the CLI exports each signal in batches on its own schedule. Out of the box, metrics go out every 60 seconds, while traces (which are in beta) and log events go out every 5 seconds. A log record can therefore reach your collector well ahead of the token and cost counters from the same run. If the default timing is too slow, you can lower `OTEL_METRIC_EXPORT_INTERVAL`, `OTEL_LOGS_EXPORT_INTERVAL` and `OTEL_TRACES_EXPORT_INTERVAL`.